Linking a Google Cloud project in Anthropic's Verification Portal can change data retention for that project on Claude Models on Google Cloud (Google managed). A platform links a project so that Anthropic can match the user profile IDs on its requests, which identify end customers, to the platform's profiles. Once the platform's company accepts zero data retention (ZDR) terms, the link can give ZDR to every end customer in the project. The platform can't unlink the project itself.